**Offering choices in an approval dialog**

Beatriz built an approval pop-up for a file-management agent that runs on the Claude Agent SDK for TypeScript. For prompts raised by a safety check, her pop-up had no suggested options to show, so she hard-coded a bare pair of buttons.

Version 0.2.49 of the SDK changed this case. From that release, permission suggestions were populated when safety checks trigger an ask response, meaning a response that asks for permission before an action goes ahead. The purpose was to let SDK consumers, apps like hers, display permission options.

Beatriz should move to version 0.2.49 or later and have her pop-up display the permission suggestions that come with those ask responses. Her users then see the options that the SDK supplies for prompts triggered by safety checks.